**Does enabling `claude.googleapis.com` add anything to my project that I need to leave alone afterward?**

Yes, one thing. When you enable `claude.googleapis.com`, the service that serves the API for Claude Models on Google Cloud (Anthropic managed), a service agent is created for that Google Cloud project. The agent has role grants, and those must stay as they are. If anyone removes them, Claude Models on Google Cloud (Anthropic managed) stops working in the project. Tell whoever reviews IAM bindings about the agent, so that its grants aren't mistaken for leftovers and deleted. The same applies in each project where you enable the service.